A founder on his third company thought of a scheduling app for choirs on Friday and had it running by Sunday. Seeing it work, he feels the idea has been proven.

Anthropic's Founder's Playbook calls this "mistaking building for validating". It describes the flow as "have an idea -> immediately build a prototype -> treat the existence of the prototype as validation". The prototype becomes a reason to believe the hypothesis was right, although nobody tested whether it is true.

According to the Playbook, until very recently building required real dev time and budget, and even a basic prototype typically took months. With that hurdle largely gone, AI makes it easy to jump straight into building. Experience is no protection, since the Playbook says many first-time and even experienced founders make the mistake. The order it requires for problem-solution fit is to validate the hypothesis first, then build.